A QA engineer, Beatriz, finds that the Python original produces wrong output for one input, and that a list lookup which crashes in Python passes silently in the port. She asks whether the port should fix the first and tolerate the second.

Amendment A2 to the run1-toml Translation Rulebook in anthropics/code-migration-kit-with-claude-code said no to both for the TypeScript port of toml 0.10.2. A2 came after the stress test and bundled 10 amendments from `diff-report.md`. It required defects in the original to be reproduced bug-for-bug and marked `BUG(port): <repro>`. Parity checks assert the defective output, and fixes wait until after parity. It also required any index access whose Python counterpart can raise `IndexError` to replicate the throw with a bounds check or carry a marker, stating that "Silent undefined is a defect."